Who stops a work item in a self-hosted Claude Managed Agents worker? When a poller claims items from the queue and passes them to the worker's item handler (`handle_item()` in the Python SDK), the handler does: it force-stops each item on its own. For that reason the poller's automatic stop signal is turned off in this arrangement. The setting is `auto_stop=False` in Python, `autoStop: false` in TypeScript, and `AutoStop: param.NewOpt(false)` in Go's `environments.WorkPollerOptions`.